**Q: The Linear connect form in Claude Tag has a checkbox about including a plugin. I usually untick extras. Safe to do here?**

Leave it selected. That box adds the Linear plugin from Anthropic's plugin marketplace, which is how Claude knows how to call Linear's API through the Claude Tag connector. The form doesn't always show the option. If yours doesn't offer it, add the Linear plugin yourself on Claude Tag's Skills and plugins tab (https://claude.ai/admin-settings/claude-tag?access=plugins). Either route gives you the pairing you want: the connector supplying Claude's Linear credential and the plugin supplying the knowledge of the API.